**Claude's answer is cut off with `stop_reason` of `max_tokens`**

*My answers are short and my `max_tokens` has always been plenty for them. On hard questions the response now ends mid-sentence. I thought the limit applied only to the visible text?*

It covers thinking too. A `stop_reason` of `max_tokens` means that Claude's thinking and its text, added together, hit the limit. A value sized for the answer alone often turns out too small once Claude reasons about a difficult request.

Which fix to use depends on whether the reasoning was useful. If the request needed it, raise `max_tokens` to leave room for both parts. If it didn't, lower the effort setting instead.